`agent_identity.wag.authorization_servers` is the setting on a self-hosted Claude Managed Agents server that lists the OAuth authorization servers to ask when an agent needs an access token. It is file-only, so it goes in the server's YAML settings file and has no environment variable. When it is missing, the server accepts no new vault credential of type `wag` (workload authorization grant), and calls made under a stored `wag` credential fail. Grants also depend on the agent identity settings and on entries in `mcp.allowed_hostnames`.